**Q: Claude Opus 5 handles my effort-only system message fine on the Claude API. On Amazon Bedrock the same conversation gets a 400. What's different?**

The model list. That message uses per-message effort, a beta that changes the effort level for later turns without touching the top-level value. In the Messages API on Amazon Bedrock, only three models support it: Claude Fable 5.1, Claude Mythos 5.1 and Claude Opus 5.5. Claude Opus 5 isn't among them, and on Amazon Bedrock it returns `Extra inputs are not permitted`. Moving to one of those three, such as Claude Opus 5.5, and sending the `mid-conversation-output-config-2026-07-01` beta value resolves it. Amazon Bedrock (`bedrock-runtime`) is listed separately with six models, but Claude Opus 5 is missing from that list as well.